About 5KB per account is what `recentNews` returns, and `recentJobOpenings` includes full job descriptions, so the first is avoided across many accounts and the second is not requested. Matching Organizations come instead from nested `"NewsItem"` (`newsPublishedAt`) and `"JobOpening"` (`jobOpeningFirstSeen`) groups within the reporting window, ordered by lead score. Only ten accounts are read closely, each by `organizationId`, up to five items, newest first on `publishedAt` or `firstSeenAt`. The remainder appear by name, marked "in the news in the window" or "hiring in the window", and the report says how many went unread in detail. The Common Room plugin's `watchlist` skill prescribes this approach.